**Code review: starting and finishing a Linked billing approval (Python)**

The change under review adds Linked billing, a beta feature of Claude Platform OAuth that lets a customer's Claude organization pay for an app's usage. Both fragments are the app's own code.

```python
extra_params = {
    "prompt": "select_account",
    "login_hint": work_email,
}

def message_on_return(error):
    if error == "access_denied":
        return "You canceled the approval."
    return ""  # Anthropic already confirmed it
```

**Comment 1: the parameters don't do what the author expects.** An app can't choose the Claude account for the approval page, and the OpenID Connect parameters `prompt=select_account` and `login_hint` don't change it. The page itself shows which account is signed in, offers a switch, and sometimes asks a signed-in person to sign in again. Tell users to check the account there.

**Comment 2: the error message assumes one cause.** Clicking **Cancel** makes no connection and does produce `access_denied` when the browser returns. The same error arrives when the person has no Admin or Billing role in any Claude organization that's eligible to link, finds no organization offered, and goes back to the app. The error has other causes as well, so use wording such as "No connection was made."

**Comment 3: the code comment is wrong.** After **Link and authorize**, the browser goes straight back to the app with no confirmation screen. An empty message leaves the person without on-screen feedback, so the app should show its own.

**Comment 4: the pull request description proposes the beta header on every call.** Linked billing on the Claude API uses the beta header `user-profiles-billing-2026-10-01`, but only requests that send `billing_policy` need it.